**`attachVideo()` replaces `renderVideo()`**

`attachVideo()` is the method to use for showing video in the Zoom Video SDK for Web, because `renderVideo()` is deprecated, according to the partner-built Zoom plugin's reference in anthropics/knowledge-work-plugins. It takes a user ID and a quality and returns a VideoPlayer element, which the application appends to the DOM itself. The example starts the camera first.

```javascript
import { VideoQuality } from '@zoom/videosdk';

const stream = client.getMediaStream();
await stream.startVideo();

const videoElement = await stream.attachVideo(userId, VideoQuality.Video_360P);
document.getElementById('video-container').appendChild(videoElement);
```